Traffic for a freshly marked customer should stay away from the workspace that has Enterprise Frontier Safeguards (EFS) turned on while Anthropic's decision is open. In such a workspace, Anthropic can refuse requests from a customer whose user profile it hasn't yet approved for EFS. A platform recognizes this waiting state when `programs.efs.status` on the user profile reads `pending`, and it reads the field again at a later time. C# and Go spell the field `Programs.Efs.Status`.